**Why `getIamPolicy` passes and `setIamPolicy` fails in Claude Tag**

On Google services that aren't refused wholesale, Claude can call `getIamPolicy`, `testIamPermissions`, `tokeninfo`, and Bigtable's `generateConsistencyToken`, which returns no credential. It can't call `setIamPolicy` on any resource, Compute Engine `setMetadata`, `signJwt`, or `signBlob`. Methods such as `generate`, `refresh`, `exchange`, `fetch`, or `acquire` ending in `Token`, `Key`, `Secret`, or `Password` are stopped too. This sorting by method name (current behavior, may change) is done on Claude Tag's federated Google Cloud identities when **Block requests that mint new credentials** is on.